**Do I give up context or output room by choosing Claude Haiku 5.5 over the pricier models?**

*I assumed Haiku gets a smaller window than Fable, Opus, or Sonnet. What really differs?*

Those limits are equal. Claude Haiku 5.5, Claude Fable 5.2, Claude Opus 5.6, and Claude Sonnet 5.6 each have a 1M token context window and 128K max output on the synchronous Messages API.

Thinking is one place they diverge. All four use adaptive thinking, where the model decides how much to think, steered by the `effort` parameter. It is always on for Claude Fable 5.2, Claude Opus 5.6, and Claude Sonnet 5.6, and on by default for Claude Haiku 5.5. On the Claude API, `effort` defaults to `high` for Claude Fable 5.2 and `medium` for the other three.